**Canned answers versus simulated servers in Claude Code plugin eval mocks**

A mocked MCP tool in a Claude Code plugin eval (`claude plugin eval`, v2.1.269 or later) can either return static text or behave like a server aware of previous calls. Static text is the default, `type: fixed`, and only that mode can deliver its body as a tool error, via `error: true` (default `false`). The simulated server is played by the judge model, following the file body as instructions with earlier calls visible as history; that mode is `type: agent`. Only there can `abort_when`, unset unless written, describe in prose the sole conditions for aborting the run.

```markdown
---
type: agent
abort_when: A call tries to delete a project.
---
Act as an issue tracker and keep IDs consistent across calls.
```